An upload that matches none of an organization's blocked Microsoft Purview labels may still carry one of them. In Claude Enterprise Inference hooks, where file checks are in beta, the AI security server sees only the labels reported in the file frame, the message describing the upload, and that report can be partial or hold nothing at all. When nothing is listed, the organization's policy for unlabeled files is the one to apply. Both cautions concern the `labels` field when `sensitivity_labels.type` is `found`.